Hana takes over the on-call rotation at an insurance software firm on Monday. She has two worries: the previous week's problems will reach her as a jumble, and the team keeps rediscovering the same causes.

Anthropic's On-Call Kit, which places Claude in a team's Slack incident channel, addresses both. Every resolved incident is appended to `lessons.md`, which Claude checks for known causes when diagnosing the next alert. Recurring patterns get promoted into reference files by pull request.

For the shift change, the kit has the `handoff` skill, a markdown instruction file for that job. On Monday morning it produces a triage-ready handoff in three parts: what happened, what it means, and what you should do. Hana reads that at the start of her rotation.